# Case study: an inventory assistant that gives wrong totals

A retailer's internal assistant, built on the Claude API, answers questions such as "How many units shipped per warehouse in March?" The application pastes a full CSV export into every prompt. Staff report incorrect sums, and the bill is higher than expected.

## Likely cause

Both symptoms match a test that Anthropic ran. It posed 25 aggregate questions, made up of sums, filtered counts, group-bys and a date filter, over a public CSV of 1,862 rows. The reference answers were computed with pandas, and prompt caching was off in both setups.

| Setup with Claude Sonnet 5 | Correct | Run cost |
| --- | --- | --- |
| Table pasted into the prompt | 7 of 25 | $5.01 |
| File uploaded, queried with code execution | 25 of 25 | $0.40 |

The pasted table added about 91,000 input tokens to each request. The uploaded version cost roughly one twelfth as much, and Claude Opus 5 behaved in the same way.

## Fix

When Claude has to compute over a table, the data belongs outside the prompt. The team uploads the export with the Files API and enables code execution, so that the model queries the file by running code.

## A related change

The assistant also calls several lookup tools whose raw responses are long. Programmatic tool calling applies a similar idea to them: Claude makes multiple tool calls from code, and the context receives only the filtered result. On agentic search benchmarks, the feature's reported outcome is a 24% drop in input tokens with a higher score. That figure comes from search tasks, so the team measures its own inventory workload before counting on a similar saving.